**Decision guide: which frontmatter fields does a Claude Code command need?**

Frontmatter is the optional YAML block at the top of a Claude Code slash command file. Each of the three fields below has a default, so the decision in every case is whether that default is adequate. The recommendations are those of the command-development skill in Anthropic's plugin-dev plugin.

**Does the prompt's first line describe the command well?** That line is what `/help` shows when `description` is absent. If it makes a poor summary, set `description` to a short string. The skill advises a clear, actionable phrase of under 60 characters.

```yaml
---
description: Review pull request for code quality
---
```

**Does the command require specific tool access?** If so, set `allowed-tools`, which states the tools that the command can use and accepts either a string or an array. Left unset, it inherits from the conversation.

```yaml
---
allowed-tools: Read, Write, Edit, Bash(git:*)
---
```

**Should a particular model run the command?** The `model` field is a string with the value `sonnet`, `opus` or `haiku`. Without it, the command inherits the model from the conversation. The skill suggests the following choices:

- Pick `haiku` for fast, simple commands.
- Pick `sonnet` for standard workflows.
- Pick `opus` for complex analysis.

```yaml
---
model: haiku
---
```

A command for which all three defaults are acceptable can leave these fields out.